**The MCP soft freeze just passed, but it's only "soft." Can I still slip in a small new feature before hard freeze?**

A new feature can't go in at that point. Between the soft freeze (2.5 months before a Model Context Protocol specification release) and the hard freeze (1 month before release), only three kinds of change can be merged: bug fixes, polish and clarifications. Even those must fall within the frozen scope, which is the release scope that release managers publish at soft freeze.

New features and substantial redesigns move to a later cycle. Clarifying wording in something already in scope is allowed during this window, while adding a capability or substantially reworking a design waits.